**Q: We don't use prompt caching at all. On `claude-fable-5-1`, is there any point in bothering with the per-message effort beta?**

Yes, because caching is not the only benefit on that model. Claude Fable 5.1 is steered less reliably by a top-level effort change made in the middle of a conversation. The replies already in the history were written at the earlier level, and Claude Fable 5.1 tends to remain consistent with them. That makes per-message effort the better choice even without a cache to protect. Leave the top-level value alone, send the `mid-conversation-output-config-2026-07-01` beta header, and append a `system` message with empty `content` and the new level in `output_config.effort`.